**Q:** So I turned dynamic workflows on for my research agent this afternoon, then went back to the session I'd started this morning and asked for a workflow run. The agent handled the job without one. Does the update need time to reach that session?

**A:** Waiting won't help. In Claude Managed Agents (beta), a session copies the agent's dynamic workflows setting when the session is created, and changing the agent later doesn't change existing sessions. Your morning session still holds the setting from before your `agents.update()`. Create a new session to pick up the change. The rule holds in the other direction too: sending `workflows: {"type": "disabled"}` to the agent doesn't alter sessions that were created while workflows were on.